A fund administrator has sixty wallets in Tres Finance and wants to collect on-chain data for four of them. The list shown to her in Claude Code stops early, and one of the four isn't on it.

The short list follows the design of the `tres-data-collection-commit` skill in the TRES Finance plugin. The skill tells Claude to present wallets as a numbered plain-text list, with each entry giving the name, a short address and the platform. If there are more than about 25 wallets, Claude is to show the first 25 and tell the user that they can reply with wallet names, addresses or IDs to narrow down.

The administrator can therefore type the missing wallet's name, address or ID, even though it didn't appear among the first 25.